**Q: After our admin changed something in the Enterprise Admin Console, the MCP servers in my own Claude Code settings and in my project's settings stopped connecting. What could cause that?**

A likely cause is **Allowed plugin MCP servers**, on the **Connectors** page under **Organization settings > Desktop 3P**. With that field filled in, Claude Code in the terminal connects only to remote MCP (Model Context Protocol) servers whose URL matches one of its entries, and it ignores the servers in developers' and projects' settings.

Two kinds of server fall outside the URL match: built-in servers and the computer's managed servers. Ask your admin whether this field is set, because servers in your own settings are ignored while it is.